**Q: Where do I look for misconception warnings in a tiered phase of the science plan from k12-lesson-differentiation? I don't want to dig through the table for them mid-lesson.**

Look directly after the tier table. In the science teacher plan of Anthropic's `k12-lesson-differentiation` skill, each tiered activity phase places one `callout` block, in note style, below the table that compares the Below, At and Above groups. The callout holds the misconception watch and the conferring move. The template asks for one sentence per tier that needs one, with a limit of two sentences per level. It also says these items must never be buried inside the table cells or inside a paragraph.